Before a user can approve changes to a deck's numbers, there has to be a concrete plan to review. In the deck-refresh skill from the anthropics/financial-services repository, that plan is a list compiled after Claude has read all of the slides. Each old value gets three things recorded against it: all the places it occurs, the precise wording used in each place, and the replacement. Building this inventory is the work of the skill's second phase.